**Microsoft 365 connector setup steps for work and school accounts**

Setup of the Microsoft 365 connector for Claude has two required parts and one optional part:

1. On Team and Enterprise plans, a Claude organization owner enables the connector for the organization.
2. In every tenant, a Microsoft Entra Global Administrator grants a one-time consent authorizing the integration.
3. Optionally, write tools are enabled, which let Claude take actions such as sending email on a member's behalf.

Nobody with a work or school account can connect until the required parts that apply to their plan are done.